**Common `claudeMdExcludes` patterns in Claude Code**

`claudeMdExcludes`, the Claude Code setting that stops matching CLAUDE.md files from loading, accepts globs and absolute paths. Three patterns cover frequent cases:

- `"**/packages/*/CLAUDE.md"` excludes the CLAUDE.md of every package and keeps the root file.
- `"**/packages/legacy-*/**"` excludes every package whose name matches the glob, with its rules files included.
- `"/home/user/monorepo/legacy/CLAUDE.md"` excludes a single file, named by its absolute path.